Maintenance logs for a wind farm run to years of technician notes, and the analysis tool built on Claude Opus 4.5 drops the oldest entries so that each request fits. It also asks for its turbine reports in two halves.

Both workarounds trace back to the limits of Claude Opus 4.5: a context window of 200K tokens, roughly 150k words, and a max output of 64K tokens. The current lineup is roomier throughout. Claude Fable 5.2, Claude Opus 5.6, Claude Sonnet 5.6 and Claude Haiku 5.5 each offer a 1M-token context window and 128K of max output on the synchronous Messages API. Measured in tokens, that is five times the context and double the output.

Any of the four lifts these limits equally. Claude Opus 5.6 is the recommended replacement for the deprecated Claude Opus 4.5.